Looking through a bundle report for his inventory app, Emeka finds `zod` twice and `@modelcontextprotocol/sdk` twice. The app depends on both directly, and the second copies appeared when he added the TypeScript Agent SDK.

The duplicates come from the entry point that he imports. The root entry, `@anthropic-ai/claude-agent-sdk`, inlines its own copies of those two libraries. The `/core` entry imports them from the project's `node_modules`, at the version ranges that the Agent SDK's `peerDependencies` declare. A bundle that already includes them then doesn't carry a second copy.

```typescript
import { query } from "@anthropic-ai/claude-agent-sdk/core";
```

Emeka compares his installed `zod` and `@modelcontextprotocol/sdk` versions with those ranges. He also confirms the other conditions: `/core` needs Agent SDK v0.3.282 or later, its types need TypeScript 5.0 or later, and it leaves out some exports, such as `getSessionMessages()`. A process should use only one of the two entries.